A product strategist preparing a talk wants one company's history to show how better models change what a product can do. Anthropic's case study on Athena Intelligence says the platform's evolution maps directly to Claude's generational improvements, in three stages. During the Claude 3 era, Athena worked primarily as a copilot, useful for individual tasks like querying data and drafting summaries, while multi-step workflows still broke down. With Claude Sonnet 3.5, instruction-following improved enough that Athena could reliably execute multi-step workflows described in plain English, which removed the need for custom model training. With Sonnet 4.5 and Opus 4.5, the platform began planning, executing, adapting and delivering end-to-end professional workflows.